An engineering manager at a fitness-class startup wants the company's Windows app to show Zoom meetings in its own interface. Before scheduling the work, he asks how many callbacks the team will have to write.

This is Custom UI mode in the Zoom Windows Meeting SDK, identified by `ENABLE_CUSTOMIZED_UI_FLAG`. According to the Virtual Method Implementation Guide in the partner-built Zoom plugin (anthropics/knowledge-work-plugins), which covers SDK v6.7.2.26830, the mode requires a set of Custom UI event interfaces with 13 methods in total. `ICustomizedUIMgrEvent` has 3, `ICustomizedVideoContainerEvent` has 6, `ICustomizedShareRenderEvent` has 3 and `ICustomizedImmersiveContainerEvent` has 1.

The count matters because the SDK demands an implementation of every pure virtual method in an interface class, and a single missing one causes an abstract class error at compile time. If the team uses another SDK version, the required methods may differ.